Picture a nightly batch script that has called Claude from Python for a long time and has only ever taken minor updates of its client library. Its requests still use the Claude API version that was current when its installed major version was released. To get the script onto a newer API version, its maintainer upgrades the Anthropic Python SDK (the `anthropic` package) to a newer major version, because the SDK's major version is what sets the API version.